A homeschool co-op instructor asks Claude for a geography lesson in a setup with no standards database attached. He wants to know whether he can still get a plan, and how he would tell that no lookup happened.

Anthropic's `k12-lesson-plan-creation` skill works with or without the Learning Commons Knowledge Graph, the connector that supplies academic standards. When it is not connected, the skill directs Claude to draft from best knowledge and to put this footer on the lesson plan:

*"Generated without the Learning Commons Knowledge Graph. Standards and misconceptions reflect general best practice."*

That line tells the instructor what the plan rests on. Two prohibitions go with it. Claude must not make up Knowledge Graph citations, and it must not credit content to curriculum materials that it has not seen.